A vice president of product is drafting a staffing plan for her company's first AI agent. Finance wants a real example of how many people such a project took and how quickly it produced something usable.

CircleCI's Chunk is one such example. Chunk is an autonomous agent, built with Claude, that identifies and resolves CI/CD-related maintenance issues. A team of 8 CircleCI engineers built it. They moved from working prototypes in days to production-ready capabilities in weeks. CircleCI had picked Claude chiefly for the Claude Agent SDK's developer experience, a clean, well-documented interface that made it fast to build. Michael Webster, Principal Engineer at CircleCI, said: "Claude allowed us to bring Chunk to market faster than we would have otherwise."